**`cache_control` with Claude citations**

`cache_control` is the field that applies prompt caching to a content block in the Claude Messages API. With citations, it belongs on the top-level `document` content blocks. The citation blocks generated in responses cannot be cached directly, but the source documents that they reference can be. Once a document is cached, subsequent requests using the same document benefit from the cached content. The field added to the document block is:

```json
{"cache_control": {"type": "ephemeral"}}
```